A note-taking app is about to ship a "do it for me" button that lets Claude take over the mouse and keyboard to file documents. The product team's draft turns the button on for everyone by default, with no explanation shown.

The button relies on the computer use tool, and the draft skips a step that Anthropic asks of developers: tell end users about the relevant risks and obtain their consent before enabling computer use in a product. Those risks differ from the ones in standard Claude API features and rise when the internet is involved. One example is prompt injection, where instructions on a webpage or in an image might override the intended task. The app should present this information first and include `{"type": "computer_toolset_20260801"}` in requests only after a user agrees.